A morning summary of customer feedback channels, once a manual ritual for Fiona Fung, ended up as a Claude task that ran automatically in the background. She offered it at Code w/ Claude SF 2026 to illustrate a habit in how her team gathered context. Whatever the question at hand, the Claude Code team's process included a second one: "Is there a way to automate it?"